**"Research preview" as applied to MCP tunnels**

Research preview is the availability label on MCP tunnels, the Claude Platform connection to private Model Context Protocol (MCP) servers, and no other label appears for the feature. It covers every model, so `claude-opus-5-6` and `claude-haiku-4-5-20251001` have the same status. It also covers both APIs that support tunnels, the Messages API and Claude Managed Agents. Under it, tunnels are provided "as-is," with no uptime, support or continuity commitment.